**Stytch MCP Server: project tools**

The Stytch MCP Server, provided by the Stytch plugin in the Claude marketplace, enables AI assistants to programmatically manage a Stytch Project. Two of its tools deal with projects themselves:

```
createProject
listProjects
```

The first creates a project and the second lists projects. They open the plugin's tool list, ahead of the tools for Redirect URLs, public tokens, secrets, Email Templates and configuration.